**Q: Am I right that each competitor gets two tables in the competitive-analysis skill from anthropics/financial-services, one with numbers and one with judgment?**

Yes. Step 6, competitor deep-dives, calls for two tables per competitor. The metrics table has eight rows: revenue, growth, gross margin, market cap, profitability, customers, retention and market share.

The qualitative table follows this template:

```
| Category | Assessment |
|---|---|
| Business | What they do (1 sentence) |
| Strengths | 2-3 bullets |
| Weaknesses | 2-3 bullets |
| Strategy | Current priorities |
```

The description of the business is held to one sentence, strengths and weaknesses get 2-3 bullets each, and the strategy row records the competitor's current priorities.